**My update call on a Managed Agents environment went through, but no webhook came. Did the delivery get lost?**

First check whether the call changed anything. In Claude Managed Agents, `environment.updated` fires only when at least one field changed, and a no-op update emits nothing. Archiving has a similar rule: `environment.archived` fires when the environment is archived, and re-archiving one that is already archived is silent.

Deletion is different. `environment.deleted` fires even when the environment was already archived, and no object is left to fetch afterwards. The fourth type, `environment.created`, reports a new environment.

If a field really did change, loss is possible. An event reaches only endpoints subscribed at the moment it is emitted, and it is dropped after up to three failed attempts, so fetch the environment to confirm its state.